Three weeks into her job as general counsel at a manufacturer, Olu wants to write down how cautious the business is for the legal assistant plugins her team uses. She knows what disaster worries everyone, but she has not yet learned what the executives habitually ask.

The "Risk posture" part of the Company Profile template, which all Claude for Legal plugins share, has three fields:

```
**Overall risk appetite:** [Conservative / middle / aggressive]
**What keeps us up at night:** [The thing that would be a very bad day]
**The question leadership always asks:** [or not known yet]
```

Olu picks conservative, middle or aggressive for the first field and describes the very bad day in the second. The third field lets her write that the question is not known yet, and she can edit the file directly once she finds out.